**Can I name my Claude skill's folder whatever I like, and which files does it need to have?**

The folder name isn't free-form. A custom skill is a folder named after the skill, and the directory name has to match the `name` field in `SKILL.md`. A skill with `name: brand-guidelines` therefore lives in `brand-guidelines/`. Only `SKILL.md` is required. The `references/`, `assets/` and `scripts/` folders are optional, and they hold material that `SKILL.md` points Claude to. A skill that uses all of them looks like this:

```text
brand-guidelines/
├── SKILL.md
├── references/
│   └── voice-and-tone.md
├── assets/
│   └── slide-template.md
└── scripts/
    └── check_contrast.py
```

A folder containing nothing but `SKILL.md` is still a complete skill.